`invalid_config_type_change` is an HTTP 400 error code in the beta Environments API of the Claude platform. The API returns it when `config.type` in a request differs from the type stored for the environment. An environment's type cannot change after creation, which is the rule this error enforces. Its details type is `BetaInvalidConfigTypeChangeErrorDetails`.

```
error_code: "invalid_config_type_change"
```